**Q: Two quick ones on Claude Code config. Can I list plugins directly in settings.json? And can one skill run at a different effort level than my session?**

Both became possible in Claude Code 2.1.80. For plugins, the release added a plugin marketplace source written as `source: 'settings'`, with which plugin entries are declared inline in settings.json. For effort, skills and slash commands gained support for an `effort` field in their frontmatter, the metadata block at the top of the file. When that skill or slash command is invoked, its `effort` value overrides the model effort level.